`user-profiles-2026-09-04` in a request's `anthropic-beta` header has two effects on enforcement data for Claude API user profiles, and earlier user profiles betas behave the same way. Responses leave out `enforcement_status` and `enforcement_actions`, the fields that describe restrictions and bans on a profile. The `enforcement_status[]` list filter also returns a `400`. Removing that beta from your requests gets you the fields.